**The local session `id` in the Compliance API**

The `id` of a local session, such as `clls_01HxKpLmNoPqRsTuVwXyZaBc`, names one session record in the Compliance API for Claude Enterprise organizations. Local sessions are those that run on users' machines, in products such as Claude Code and Cowork in Claude Desktop. Each record corresponds to one client session ID. A new record starts when the user opens a new conversation in the client or clears the context. The format of `id` might change without notice, so an integration should treat the value as an opaque string.